**Q: I figured a quoting skill would mostly be about producing the first quote. Why does the `quote-build` skill in Claude for Manufacturing spend so much attention on revisions?**

A: It follows where the work goes. The `quote-build` skill in Anthropic's Claude for Manufacturing plugin has a reference file, `revisions.md`, that opens with the claim "Most of an estimator's time goes into revisions, not first drafts." For that reason the skill treats the negotiation loop, meaning the rounds in which a customer comes back on a quote and the quote gets revised, as core behaviour rather than a follow-up feature. Handling a customer who asks for a better price, an earlier date or a dropped finish is part of the skill's main job, on the same footing as the first draft.